A shared request builder that attaches sampling settings to every call can cause trouble once it targets Claude Fable 5.2. Some values of those settings are rejected by `claude-fable-5-2`, and the Claude API answers with a 400 error. The advice for this model is to send none of them, which means dropping `temperature`, dropping `top_p` and dropping `top_k` from the request.